While Aiko was writing database migrations with Claude Code, a teammate asked about a caching bug she had investigated the day before in another conversation. Her habit was to quit Claude Code, relaunch it from the shell, and hunt for the old conversation.

She can make the switch without quitting. The `/resume` command in Claude Code switches to a different session from inside an active session:

```text
/resume
```

A session is a saved conversation tied to a project directory, and Claude Code saves each one continuously to a local transcript file, so the migration conversation stays available for her to return to later. The related command `claude --resume` is the entry point from the shell, whereas `/resume` is typed within a conversation that is already open.